**Marketplace source objects in the Claude Code allowlist**

A plugin marketplace is a catalog of plugins that Claude Code fetches from a git repository, a URL, or a local path. Administrators limit which marketplaces are permitted with `strictKnownMarketplaces`, a managed setting whose value is a list of source objects. The entries fall into three groups according to how they are compared.

*Exact entries* name a single source:

```json
{ "source": "github", "repo": "your-org/approved-plugins" }
{ "source": "git", "url": "https://gitlab.example.com/tools/plugins.git" }
{ "source": "url", "url": "https://plugins.example.com/marketplace.json" }
{ "source": "file", "path": "/opt/marketplace/marketplace.json" }
{ "source": "directory", "path": "/opt/marketplace/plugins" }
```

The `github` and `git` forms accept an optional `ref` and `path`. The `file` and `directory` forms take absolute paths.

*The owner wildcard*, `{ "source": "github", "repo": "your-org/*" }`, matches every repository under one GitHub owner and requires Claude Code v2.1.223 or later. The `*` has to replace the entire repository name. Claude Code ignores `*/plugins` and `your-org/tools-*` as invalid, so they match nothing. On the allowlist the wildcard is case-sensitive, follows the exact rules for `ref`, and accepts any `path` unless the entry pins one.

*Pattern entries* are regular expressions:

```json
{ "source": "hostPattern", "hostPattern": "^github\\.example\\.com$" }
{ "source": "pathPattern", "pathPattern": "^/opt/approved/" }
```

A `hostPattern` is tested against the host of `github`, `git`, and `url` sources, and a `github` source always counts as `github.com`. It suits a GitHub Enterprise Server or GitLab host on which developers create their own marketplaces. A `pathPattern` is tested against the `path` of `file` and `directory` sources. Both can match anywhere in the string, so a host pattern needs `^` and `$` to cover the whole host, and a path pattern needs a leading `^` to pin a directory prefix.